The Rally MCP plugin (rally-mcp), listed in the Claude marketplace, includes tools for building and managing studies. They are `build_study`, `build_screener`, `build_survey`, `close_study` and `get_consent_forms`. The listing describes drafting new studies through conversation and managing studies as things a user can do with Rally's MCP server. It also cautions that Anthropic does not control which tools developers make available and cannot verify that they won't change.